The error code `invalid_grant`, received while refreshing a user's tokens in Sign in with Claude (beta), is the app's cue to consider that user signed out. Recovery is a new sign-in that requests offline access, the approval that lets the app keep its access. One caution applies to apps that keep tokens on each device: a sign-in with offline access ends the user's tokens on their other devices. Such an app should let the user start the sign-in instead of launching it on their behalf.